The `bedrock-runtime` endpoint of Amazon Bedrock offers thinking titles in beta, with a caveat for older models. Titles are short status lines streamed through the Messages API while Claude thinks, and they need the `thinking-display-titles-2026-12-01` header. On this endpoint, Claude 4.6 and earlier models might reject that header with a 400 error. If that happens, omit the header and set `thinking.display` to a value other than `"titles"`.